During a planning call, the chief people officer asks Noor what happens if more staff leave than expected. Noor's usual method is to save a second copy of the file, change the number, and compare the two versions by eye.

Claude for Excel, a sidebar available on all paid plans, runs this kind of what-if scenario directly. Noor states the new assumption, and Claude recalculates and summarizes what shifted across departments, totals and downstream calculations. Claude Academy's HR headcount planning tutorial used this prompt:

```
Update the plan to assume 15% attrition instead of 10%. Show me what changes across departments.
```

Claude updated the model and returned a before/after comparison by department, which showed the teams hit hardest. Since the model itself is updated, Noor should know that undo (Cmd+Z or Ctrl+Z) reverses most actions.